**We plan to use Claude's analysis to decide whether to close one of our warehouses. With a carefully built prompt, do we still need someone to check it?**

Yes, have someone check it. Even the most advanced language models, Claude included, can sometimes hallucinate: they generate text that is factually incorrect or inconsistent with the context they were given. In your case that could be a throughput figure that doesn't match your own spreadsheet.

Techniques such as permitting Claude to admit uncertainty, grounding it in direct quotes and requiring citations significantly reduce hallucinations. None of them, alone or combined, eliminates hallucinations entirely. Critical information should always be validated, and this matters most for high-stakes decisions, which a warehouse closure is. Compare the numbers and claims that drive the recommendation against your original records before acting on them.